Case 47 in a test suite for a SQL-writing assistant on the Claude API fails under every prompt and configuration the team has tried. They labelled it "very hard" and have spent a week tuning prompts against it.

A 0% pass rate across all variants more often signals a broken case than a hard one. The eval health check that applies is whether a reference solution exists and passes: each case should ship with at least one gold answer, meaning a known-correct output, that the grader actually accepts.

The spot-check is direct. Take the reference query for case 47 and run it through the same grader that scores the model's output. If the grader rejects its own reference, or no reference exists, the case needs repair before its score is read as evidence about the assistant.